**Vague prompts: the hidden talent story**

A vague prompt is one that states a task without saying what the result should look like. Claude Academy's Claude with Amazon Bedrock course illustrates it with "write a short story about a character who discovers a hidden talent." Claude could answer with 200 words or 2,000 words, center on one character or introduce five, and use very different story structures. Adding specific guidelines to that prompt brings the output much closer to the user's needs.